Staff in a logistics company's finance team ask why their managed Claude Desktop offers no plain conversation area and no deeper analysis of files. Both features are opt-in, and an administrator turns them on with two boolean keys.

Claude Desktop v1.13576.0 (2026-06-16) added `chatTabEnabled`, which allows the Chat tab. Two days later, v1.14271.0 (2026-06-18) added `chatAdvancedFileAnalysisEnabled` for advanced file analysis. Those are the MDM names for plist or registry deployment. The JSON names, used in a local file or bootstrap remote configuration, are `chatSurface.enabled` and `chatSurface.advancedFileAnalysis`:

```json
{
  "chatSurface": {
    "enabled": true,
    "advancedFileAnalysis": true
  }
}
```

Both keys were Beta until v1.21459.0 (2026-07-14), which made the Chat tab and advanced file analysis generally available. That release left availability and defaults unchanged, and both remained opt-in.